Debugging a sort-related 400 on the Claude Compliance API's list of remote (cloud-run) sessions takes three questions. Does every filter suit the chosen order? If sorting by update time, is `updated_at.gte` or `updated_at.gt` present? And is that bound on the first page no more than 30 days old? A "no" to any of them explains the `invalid_request_error` from `GET /v1/compliance/apps/sessions/remote`. All three checks revolve around the value given to `order_by`, in particular `order_by=updated_at`.